Before merging edits produced by rounds of eval-driven tuning, a reviewer asks of each one how it makes the Claude-powered app better. A description of the activity, like saying that the system prompt was reworded, leaves that question open. The reviewer's trust in the diff rests on the final `/claude-api hillclimb` report, which therefore lists the changes applied right now and gives each a specific, single-sentence rationale taken from `change.md`.